**Is the bare hostname enough in `authorization_servers`?**

*For split metadata on our Claude Enterprise MCP tunnel, I planned to list only the tunnel host in the protected-resource document, even though our new issuer has a path. Close enough?*

It has to be exact. In the MCP server's `/.well-known/oauth-protected-resource`, the `authorization_servers` entry must equal the new `issuer` from the authorization server's metadata, path included. An issuer ending in `/realms/example` needs that suffix here as well.

The bare tunnel hostname is correct only for an issuer without a path, as in this excerpt, where `docs` is the MCP server's route and `auth` is the authorization server's:

```json
{
  "resource": "https://docs.abc123.tunnel.anthropic.com/mcp",
  "authorization_servers": ["https://auth.abc123.tunnel.anthropic.com"]
}
```